An office manager at a plumbing firm receives a file of social posts and has two worries: whether anything has already gone live, and whether a picture made for one network will appear on another. The worked example for the social-content-engine skill, part of Anthropic's small-business plugin, shows Claude addressing both points when it hands over a CSV of posts for import into Buffer or Later. In that example, about a made-up HVAC company, the handover includes this note:

```
Two things to know before you import:
  - The Jul 8 Facebook row reuses the Instagram image, cropped to 1200×630
  - Nothing publishes until you import it and hit schedule
```

The first line flags the row that borrows another channel's image in a different crop. The second makes clear that the file alone posts nothing, and that importing and scheduling are steps the owner takes.